The design for a camping-gear rental tool includes a slider for how long Claude keeps a price list, running from 30 minutes to 120 days, plus an "extend" button.

Claude Platform's Files API supports part of that design. Its `expires_in_seconds` parameter is a whole number of seconds counted from the upload, with a minimum of 3,600 (1 hour) and a maximum of 7,776,000 (90 days). Both ends of the slider fall outside that range and must be pulled in. The button cannot adjust an existing file, because the expiry is chosen at upload and can't be changed later. A list needed for 120 days can be uploaded without an expiry and deleted afterwards.

In TypeScript (SDK 0.119.0 or later), the parameter goes to `client.files.upload`. Expiry is not a guaranteed-deletion control for data handling. Amazon Bedrock and Google Vertex AI lack the Files API.